**Q: Deposit, payment window, validity: where do a proposal's terms come from if I've never written any down?**

A: The proposal-builder skill in Anthropic's small-business plugin tells Claude to pull the owner's standard terms from past proposals first. Only if none exist does it use conservative defaults, and those are flagged for the owner to confirm:

- Deposit: 30% to 50% for material-heavy work, less for pure labor.
- Payment: net 15 or net 30, matched to what the owner's invoices already say.
- Validity: 30 days, or shorter when material prices are moving.
- Change orders: written approval before work proceeds.